**Q: I took Anthropic's courses on anthropic.skilljar.com a while back. I assume I can keep grabbing my certificates from there whenever I need them?**

Not for much longer. Anthropic's old course site, anthropic.skilljar.com, closes in early December. After that you won't be able to sign in there, see your course history, or download certificates.

Two things are worth doing before the closure. Import your history into Claude Academy, Anthropic's current home for courses and tutorials, and save any certificate PDFs you want to keep from the old site. The import needs a Claude account with the same email you used on anthropic.skilljar.com.